Marketers who keep their Google Ads, Meta, GA4, LinkedIn or TikTok data in Whatagraph may want Claude to handle recurring work on it, such as daily checks, pacing, weekly reports and tracking checks. A plugin in the Claude marketplace offers playbooks for those jobs, and its listing also names a sweep across every client, live shareable reports, scheduled checks and approved campaign edits. That plugin is called Whatagraph Marketing, and the listing says its channel coverage extends beyond the five platforms named here.